Most conversations with a bike-shop inventory assistant never touch the desktop point-of-sale program, so its developer wants the screen-control definitions loaded only on demand. She puts `defer_loading` on the `computer_toolset_20260801` entry and gets an `invalid_request_error`.

On client toolsets (computer use and browser use), that flag goes on each member inside `configs`, as in `"screenshot": { "defer_loading": true }`. Every enabled member must have the same value, because under tool search the toolset loads and expands as one definition. Mismatched values return the same error.

Two more steps follow once all enabled members defer. She declares a tool search tool, such as `tool_search_tool_bm25_20251119`, in the same request and leaves it non-deferred, since only it can surface the toolset. She also moves `cache_control` off the toolset entry and onto a non-deferred tool, because deferred definitions are not part of the cached prefix.